**Is `strictPluginOnlyCustomization` all or nothing?**

*I thought this Claude Code setting was just a Boolean. We want to block personal skills and hooks but keep letting people add MCP servers.*

It isn't limited to a Boolean. In Claude Code managed settings, `strictPluginOnlyCustomization` takes either `true`, which locks every surface (each kind of customization it covers), or an array naming only the surfaces you want locked. The names are `"skills"`, `"agents"`, `"hooks"` and `"mcp"`. For your case, list two of them in `managed-settings.json`:

```json
{
  "strictPluginOnlyCustomization": ["skills", "hooks"]
}
```

That configuration locks skills and hooks from user and project sources, while agents and MCP servers remain unlocked. Locking any surface also stops skills-directory plugins, the plugin folders under `~/.claude/skills/` or `.claude/skills/`, from loading.